**Q: Still on Claude Haiku 4.5 for our Managed Agents work. Any numbers on Haiku 5.5?**

Anthropic ran both on a Claude Managed Agents task set, with Claude Haiku 4.5 as served and Claude Haiku 5.5 at `medium` effort. Haiku 4.5 passed 62% of attempts and Haiku 5.5 passed 93%. Token cost per attempt fell from $0.041 USD to about $0.010 USD, and the cost per passed attempt was about 84% lower on Haiku 5.5.

These results come from one run per model. Before you move production traffic, work through the Claude Haiku 5.5 migration guide and compare the two models on your own tasks, using score and cost per completed task.